**Doesn't each retry of a Managed Agents webhook get a fresh ID? I was going to dedupe on session ID plus event type instead.**

Retries keep the ID. The top-level `event.id` is per event, not per delivery, so every retry carries it unchanged, and it is the right key for deduplication. It has the same value as the `webhook-id` header.

After `client.beta.webhooks.unwrap()` returns the verified `event`, check the ID before doing any work. In a Python Flask handler, where `seen_event_ids` is your own collection of IDs already handled:

```python
if event.id in seen_event_ids:
    return "", 204
seen_event_ids.add(event.id)
```

An already-seen ID still gets a success response such as 204, which acknowledges the delivery without processing the event a second time.